An administrator at an engineering consultancy is about to approve having a partner tool's Claude usage charged to his company's Anthropic account. He assumes that, since his company pays, its own account settings will govern those requests, and he stops to check.

The assumption is wrong for data retention. With Anthropic's linked billing, which is in beta, the customer's Claude Platform organization pays for the usage, but the requests run in the partner's organization. The customer's data retention settings therefore don't apply, and that includes zero data retention. Anthropic also tells customers not to link if they need HIPAA, FERPA, or customer-managed encryption key (CMEK) coverage for this usage. Before approving, he confirms whether any of those three kinds of coverage is needed for the usage in question and notes that his retention settings will not carry over.